Automatic model switching is a feature of the Claude apps and Claude Code that is enabled by default the first time a user selects Claude Opus 5.6, Opus 5.5, or Opus 5. When a request falls back after a safety check flags it, Claude re-runs the blocked request on a less capable model in the same conversation. If the switch happens in the main conversation, a notice appears and the response is labeled with the model that answered. The Claude API differs: switching isn't active by default there, and customers must opt into and configure fallbacks.